The Zoom plugin is a partner-built Claude plugin in Anthropic's knowledge-work-plugins GitHub repository, and its video-sdk skill includes an API reference for the Zoom Video SDK for Web. That reference describes the SDK as a hierarchy. The `ZoomVideo` module sits at the top, a singleton `VideoClient` sits beneath it, and the client leads to a `Stream` for media operations and to feature clients such as chat and recording.

```
ZoomVideo (module)
  └── VideoClient (singleton)
      ├── Stream (media operations)
      └── Feature Clients (chat, recording, etc.)
```